Where does the format description go in a prompt aimed at consistent Claude responses? In Anthropic's examples it comes after two things: who Claude is and what the job is.

```text
You're a Customer Insights AI. Analyze this feedback and output in JSON format with keys: ...
```

Here "Customer Insights AI" is the role and "Analyze this feedback" is the task, with the keys arriving afterward. A second example assigns the role "Sales Intelligence AI", requests today's sales report, and only then gives its template. Both lead with a role and task.